**I've been building software for years, so my instinct is one agent for planning, one for coding, one for testing, one for review. That's the split Anthropic recommends, isn't it?**

No, Anthropic advises against it. The second pre-adoption check in its article "Building multi-agent systems: When and how to use them" is that decomposition follows context, not problem type. In its words: "Group work by what context it requires, not by what kind of work it is." An agent that builds a feature should therefore also handle that feature's tests, because it already holds the needed context. Anthropic describes one experiment with planner, implementer, tester and reviewer agents in which the subagents spent more tokens on coordination than on actual work, and it likens role-based handoffs to a "telephone game" that loses fidelity at each pass.